A request ID inserted into the first line of a system prompt looks harmless, yet it costs the cached content after it on every Claude API call. The same happens when the tool set varies or keys come out in a non-deterministic order. Keeping the system prompt frozen, fixing the order of tools and thinking carefully about where volatile content goes are the design responses. All three follow from one rule of prompt caching: it is a prefix match, and a single changed byte in the prefix invalidates whatever comes later.